**Speeding up startup for scripted Claude Code**

Roughly tenfold faster startup is available for non-interactive Claude Code work. The slower default for `claude -p` and the TypeScript and Python SDKs includes a hunt for local `CLAUDE.md` files, settings and MCPs (MCP server connections to outside tools). To get the faster start, add `--bare` to the `claude -p` command line; it currently has to be requested explicitly.